**Our pipeline has tests that tell us when a coding attempt failed. With Claude Opus 5.5, which effort should the first pass use, and which the second?**

Begin at `low` and send only the failures to `high`. Anthropic compared four policies task by task from its September 2026 Claude Opus 5.5 runs on a subset of SWE-bench Pro, a software engineering benchmark. Ranges span run pairings:

| Policy | Solved | Cost (USD) |
| --- | --- | --- |
| `low`, then `high` on failures | 96.4% to 97.5% | about $0.17 |
| `medium`, then `high` on failures | 96.0% to 97.1% | about $0.24 |
| Everything at `high` | 94.8% to 95.8% | $0.29 |
| `high`, re-run on its own failures | 96.9% | $0.31 |

The `low`-first policy was the cheapest. The benchmark is public, so confirm the ordering on your own tasks.